**Q: Blocking unwanted incoming calls for Zoom Phone sub accounts through the API: which scope, and which calls?**

The classic OAuth scope `phone:master`, which views and manages all sub accounts' Zoom Phone information, includes the inbound blocking APIs. In the scope reference of the partner-built Zoom plugin in Anthropic's knowledge-work-plugins repository, the account-wide rules are handled by Add an account's inbound block rule, Update an account's inbound block rule, List an account's inbound block rules and Delete an account's inbound block rule. For a single extension there is Add an extension's inbound block rule, while Mark a phone number as blocked for all extensions applies across extensions. The list also has Update a blocked list and List an account's inbound blocked statistics.